A support team lead named Tomás notices that his internal search tool keeps putting an outdated troubleshooting page above the one his agents actually use. He asks whether the tool can be told which results helped.

The Glean Client API has an endpoint for this, documented in the enterprise-search skill from Anthropic's claude-tag-plugins repository. `POST /rest/api/v1/feedback` reports user or agent actions on search results so that the ranker, the part that orders results, can learn from them.

Two fields are required. `event` is a string naming the action, such as `UPVOTE`, `DOWNVOTE`, `CLICK`, `VIEW`, `DISMISS` or `SEEN`. `trackingTokens` is an array of strings holding the per-result tokens that come back with each search result. To report that the outdated page was rejected, Tomás's tool would send:

```json
{"event": "DOWNVOTE", "trackingTokens": ["token-from-search-result"]}
```

His tool therefore has to keep each result's `trackingToken` from the search response.